**Separate confirmation event types for MCP tools, built-in tools and my own tools?**

*Writing a Java approval service for Claude Managed Agents. I'm guessing three handlers.*

One is enough. In Claude Managed Agents (beta), `agent.tool_use`, `agent.mcp_tool_use` and `agent.custom_tool_use` events are all answered with the same `user.tool_confirmation` event, one per call.

Filter before you send. Only calls whose `evaluated_permission` is `"ask"` can be confirmed; the field is `evaluatedPermission` in Java and PHP, and `EvaluatedPermission` in C# and Go. Confirming an event with any other value gets a 400 error from the API. That covers calls the server denied under the `auto` policy, which your client cannot override.

On Amazon Bedrock, an `agent.custom_tool_use` event carries this field only if one of the agent's custom tools sets a permission policy.